Priya sells printed tote bags on the side and has no technical background. She is curious about researching and running ads through Claude, but she wonders whether she must pay before trying it, whether she has to handle developer credentials, and what she would even type first.

The listing for the AdWhispr Ads plugin for Claude speaks to all three points. A free tier is included, and there are no API keys to manage. The listing also suggests two prompts to try. One is a research question: "Who has the best ads in my niche?" The other is an execution request: "Launch a Google Search campaign for my store at $20/day." Launching relies on connecting her own ad account once via OAuth, and the listing states that every campaign is created paused until explicitly resumed.